Having replaced the SDK's ready-made loop with her own, the maintainer of a homework-research helper can't tell where the rule about allowed websites belongs now. She considers adding an `if` before each page visit.

The rule stays on the driver. In the browser toolset, in beta in Anthropic's Python and TypeScript SDKs, a URL policy is a check you configure for `navigate` calls. Anthropic's example loop without the tool runner passes it when constructing the driver, a subclass of `BetaAbstractBrowserToolset20260801` named `MyBrowser`:

```python
with MyBrowser(backend, url_policy=url_policy) as browser:
    ...
```

```typescript
const browser = new MyBrowser(backend, { urlPolicy });
```

Python spells the option `url_policy`, and TypeScript passes `urlPolicy` in an options object. `backend` is your wrapper around a browser automation library. A `ToolError` from the policy reaches Claude as written, so leave local paths out of its text.